**Q: My `claude remote-control` server on a build older than v2.1.318 shows `Session failed: spawn error:` and an `ENOENT` naming a program file. That proves the program is missing, doesn't it?**

Not on that build. Before Claude Code v2.1.318, a Remote Control session that failed because its working folder was missing showed `Session failed: spawn error:` and an `ENOENT` message that named a program file instead of the missing folder. A missing program file can produce the same kind of error, so check whether the folder still exists too.

From v2.1.318 on, a missing folder is reported as `Session failed: working folder not found:` followed by the quoted path. If the folder is gone, restore it and start the session again or stop the server. If the server has exited, rerun `claude remote-control` from an existing folder.